**Q: I'd rather script it myself. How do I convert an instrument file with allotropy in Python, and how can I see every vendor it knows?**

The reference for the instrument-data-to-allotrope skill, in the Bio-Research plugin of Anthropic's knowledge-work-plugins repository, uses two imports: `Vendor` from `allotropy.parser_factory` and `allotrope_from_file` from `allotropy.to_allotrope`. `Vendor` is the enum that identifies instruments, so looping over it and printing `v.name` and `v.value` lists all supported vendors. Passing a file path and an enum value to `allotrope_from_file` converts the file to ASM, the Allotrope format. This example converts a Beckman Coulter Vi-CELL BLU CSV:

```python
from allotropy.parser_factory import Vendor
from allotropy.to_allotrope import allotrope_from_file

# List all supported vendors
for v in Vendor:
    print(f"{v.name}: {v.value}")

# Convert file
asm = allotrope_from_file("data.csv", Vendor.BECKMAN_VI_CELL_BLU)
```